Rafael maintains a sync job at a media agency that reads a spreadsheet of bots and client workspaces and assigns each bot to its workspace. Most rows succeed, but a few old client projects come back with HTTP 400, and one retired bot is refused.

Both symptoms match how the Claude API's Create Service Account Workspace Member endpoint, `POST /v1/organizations/workspaces/{workspace_id}/service_accounts`, treats archived items. Adding a service account to an archived workspace returns HTTP 400. An archived service account cannot be added to a workspace, and the request is rejected.

Rafael can have the job skip spreadsheet rows whose workspace or service account has been archived. For the remaining rows, the call still needs an OAuth access token with the `org:admin` scope, as Admin API keys are not accepted.